**When I chain `thenApply` onto an async Claude call in Java, whose thread runs my code?**

Normally it's a thread from the client's completion executor. Each Anthropic Java SDK client has one, and it does three jobs. It starts async requests, it processes their responses, and when a call completes, it runs the callbacks you chained onto that call's future with methods such as `thenApply`.

Your callback therefore shares an executor with the SDK's own async work, which matters if the callback blocks. Three cases run elsewhere: a callback added after the future has completed runs on the thread that adds it, `Async`-suffixed methods such as `thenApplyAsync` skip the completion executor, and async stream handlers use the `streamHandlerExecutor`.